**Computer use: the testing process**

Computer use, Claude's feature for controlling a desktop, follows a structured approach when Claude is given a testing task. Claude:

1. Opens a browser and navigates to your application.
2. Executes each test case step by step.
3. Takes screenshots to verify visual behavior.
4. Refreshes the page between tests to ensure a clean state.
5. Documents results with specific details about what passed or failed.
6. Provides a summary report with actionable findings.